**`Opportunity` and `OpportunityLineItem` fields**

`Opportunity` and `OpportunityLineItem` are two Salesforce sObjects (object types) covered by the salesforce-api skill reference in the claude-tag-plugins repository. Common `Opportunity` fields are `Name`, `Amount`, `StageName`, `CloseDate`, `Probability`, `Type`, `LeadSource`, `AccountId`, `OwnerId`, `IsClosed`, `IsWon` and `ForecastCategory`. `OpportunityLineItem` has `OpportunityId`, `Product2Id`, `PricebookEntryId`, `Quantity`, `UnitPrice` and `TotalPrice`. Both lists appear among the reference's common objects and fields for the Salesforce REST API.